Job function and seniority are the two criteria by which one Claude marketplace plugin says users can find decision-makers at a company. Its listing also describes enriching contacts with email addresses and tracking hiring signals drawn from job postings. Account lists and contact lists can be built and managed "without leaving your conversation," in the listing's words. The plugin that makes these claims is Sumble.